Warehouse planners at a furniture retailer use a vendor's Claude-based forecasting assistant. The developer who owns the integration is writing a status note and has typed, "Once Anthropic approves us, the extra safeguards switch on automatically." The sentence needs a condition.

The safeguards in question are Enterprise Frontier Safeguards (EFS), which is in beta. When Anthropic approves a company that applied from a vendor's link, the company's requests through that vendor get EFS only if the vendor supports it. The developer should therefore ask the forecasting vendor whether it does before promising anything.

The note should also record the scope. Through the vendor, approval covers only the company's internal use, such as its own planners working in the tool. The application asks the company to confirm this, so whoever submits it should know how the tool is used.